Nested maps describing tool inputs have taken over a file in a Go app for birdwatchers, where Claude looks up sightings by species. The author would rather describe inputs with the language's own types. With the Anthropic Go SDK's beta tool runner, which automates the tool use loop, a tool's schema is generated automatically from `jsonschema` tags on a Go struct.

```go
type SightingInput struct {
    Species string `json:"species" jsonschema:"required,description=The bird species"`
}

sightingTool, err := toolrunner.NewBetaToolFromJSONSchema(
    "get_sightings",
    "Get recent sightings for a species",
    func(ctx context.Context, input SightingInput) (anthropic.BetaToolResultBlockParamContentUnion, error) {
        return anthropic.BetaToolResultBlockParamContentUnion{
            OfText: &anthropic.BetaTextBlockParam{Text: "3 sightings of " + input.Species},
        }, nil
    },
)
```

The tag marks `species` as required and supplies its description, and the handler receives a typed `SightingInput`. The `toolrunner` package is imported from `github.com/anthropics/anthropic-sdk-go/v2/toolrunner`.